Two days after the operator of a fantasy-football league cut an abusive member's link to his Claude account, the member was back and posting. Cutting the link had not acted as a ban.

In signing in with Claude, a beta feature, that link is a sign-in connection, and unlinking ends it without blocking the user. He can still sign in. If he also approves offline access, which lets the app keep its access, a new connection is made; this is the only way to link again, because an unlink can't be reversed. His `sub`, the claim in the ID token that the app can use to recognize him, is unchanged by unlinking. To keep him out, the league's app must block that `sub` itself and refuse any sign-in that carries it.